The linking process in Anthropic's Verification Portal takes a cloud account through three steps. First, you identify the AWS account, Google Cloud project, or Microsoft Azure subscription. Second, you grant verification access to it. Third, you verify that access. Until verification succeeds, the attempt is saved only in your browser, so other admins of your organization see the account as not linked.